**Q: If I move our instructions from the managed CLAUDE.md file into the `claudeMd` key in Claude Code's managed settings, does the scope or load order change?**

Neither changes. The `claudeMd` key holds managed CLAUDE.md content inside `managed-settings.json`, and that content covers all users on the machine, in any repository. Its precedence matches that of a separately deployed managed CLAUDE.md file: Claude Code loads it before the user CLAUDE.md and before the project CLAUDE.md. Make sure the key lands in managed or policy settings, since `claudeMd` has no effect in user, project, or local settings. Because the scope is machine-wide, guidance meant for one repository still belongs in a committed project CLAUDE.md.